**Token lifetime and intended recipient at a Claude Tag gateway**

Ten minutes after issue, an identity token that Claude Tag sends to your gateway (the service fronting your internal systems) expires. Tolerate clock skew of no more than 60 seconds when you test for that, using the `exp` claim. The token also states which gateway it's meant for: the gateway address in the form the console saved, with the host lowercased. That value arrives inside a one-element JSON array, so the JWT library's audience option is the way to validate this claim, which is `aud`.